**Who is responsible for an app shown in a Claude conversation**

When a project board or dashboard from a connected service appears inside Claude, its content is the responsibility of the developer who provides the connector. Your confidence in the app should go no further than your confidence in that developer. This holds for any interactive connector, the kind that displays its own app in the conversation. For a sign of how closely Anthropic has looked at a given connector, check which verification label it carries: Verified, Community, or Custom.